A karaoke app's backend looks up its registered alert address at every startup, expecting to find the secret for checking Anthropic's signatures. The secret is never in the reply.

An organization webhook endpoint (beta on the Claude API, header `webhooks-2026-10-07`, managed under `/v1/organizations/webhooks`) looks like this:

```json
{
  "id": "wep_011CZkZDf8HnUq2mTxRbVn4s",
  "url": "https://example.com/anthropic-webhooks",
  "name": "Enforcement actions",
  "description": "",
  "enabled_events": [
    "user_profile.enforcement_action_opened",
    "user_profile.enforcement_action_resolved"
  ],
  "state": "enabled",
  "disabled_reason": "",
  "created_at": "2026-10-20T19:00:00Z",
  "updated_at": "2026-10-20T19:00:00Z"
}
```

The missing field is `signing_secret`, a string with the `whsec_` prefix that is created with the endpoint. Only the responses that create the endpoint or replace the secret include it. The backend should store it securely at that moment and load it from there; if it was never saved, replacing the secret returns a new one. Delivery of the two user profile events shown isn't live: Anthropic doesn't send them.